**`client.beta.messages.batches.create`**

`client.beta.messages.batches.create(requests=batch_requests)` is the Anthropic Python SDK call that submits a batch to the Message Batches API in the Claude Cookbook's batch processing tutorial (October 8, 2024). It sits under the client's `beta` namespace and takes the list of requests through the `requests` argument. The object it returns includes the batch's `id`, for example `msgbatch_01GgqTz9XzriGNHzTSGZsJJ8`, along with `processing_status` and `created_at`.

```python
import anthropic

client = anthropic.Anthropic()
batch_requests = [
    {
        "custom_id": "question-0",
        "params": {
            "model": "claude-sonnet-5-5",
            "max_tokens": 1024,
            "messages": [{"role": "user", "content": "Why do leaves change color in autumn?"}],
        },
    }
]
response = client.beta.messages.batches.create(requests=batch_requests)
print(f"Batch ID: {response.id}")
print(f"Status: {response.processing_status}")
print(f"Created at: {response.created_at}")
```